**Q: After a run of the Autonomous Coding Agent Demo from claude-quickstarts, my project has a `claude-progress.txt`. That's the source of truth for the project, isn't it?**

No, the README of Anthropic's demo gives that role to `feature_list.json`, which holds the test cases and is labeled the source of truth. `claude-progress.txt` contains session progress notes.

Besides those two, a generated project directory contains `app_spec.txt`, a copy of the application specification, and `init.sh`, the environment setup script. It also has `.claude_settings.json` with security settings, plus the generated application code. The README's layout is:

```
my_project/
├── feature_list.json         # Test cases (source of truth)
├── app_spec.txt              # Copied specification
├── init.sh                   # Environment setup script
├── claude-progress.txt       # Session progress notes
├── .claude_settings.json     # Security settings
└── [application files]       # Generated application code
```